**If I start a chat with Claude by typing, do I have to open a new chat to start talking out loud?**

A new chat isn't needed. Claude's voice mode, a beta feature for spoken conversations on all plans, lets you move between text and voice inside one conversation. The earlier context carries over when you switch, so nothing is lost.

This works in both directions. You can type at first and then continue hands-free, or you can be speaking and drop back to the keyboard for something specific, such as a URL or a piece of code. Voice mode is available on Claude Mobile (iOS and Android), Claude Desktop, and the web.